A developer at an advisory firm generates buyout workbooks from Python. In the latest file, every cell of the what-if grid shows the same return.

Anthropic's lbo-model skill, from the model-builder plugin in the financial-services repository, treats that as a sign of an error. Each cell in a sensitivity table should show a different value, and if all are the same, the formulas aren't varying correctly.

The skill warns that Excel's DATA TABLE function may not work with openpyxl, the Python library it uses for standalone .xlsx files. For LBO (Leveraged Buyout) models it says to write explicit formulas that reference the table's row and column headers instead. Those formulas use mixed references, such as:

```
$A5   (row input)
B$4   (column input)
```

The developer's fix is to write a formula in each cell that points to its own row header and column header.